Try as she might, a developer at a recruiting agency can't select the safeguards option for the workspace that has long served the agency's job-description generator. The workspace is on **Legacy ZDR**, under the Legacy Zero Data Retention arrangement that the agency holds, and it runs on Claude Platform on AWS.

Nothing is broken. The Claude Console doesn't allow the **Enterprise Frontier Safeguards** card to be selected for an existing workspace on Legacy ZDR. An organization with that arrangement that wants Enterprise Frontier Safeguards (EFS, in beta) uses a new workspace and selects the card during creation. The card needs a bucket, so she adds the agency's bucket and confirms that it passes **Test setup** before she creates the workspace. To be covered by EFS, the generator's requests then go to the new workspace.